**How to cut Claude API coding costs by escalating only the failures**

This technique applies to Claude models with an effort parameter (`output_config.effort`) and to workloads that have a usable failure signal, such as tests, a checker or a validator. It suits long-horizon coding, where effort has a real price in both directions. In Anthropic's published coding runs, every step down cost a single-digit number of pass-rate points while substantially reducing cost per task, and the highest settings added little for many times the spend.

1. Confirm that something can tell a failed output from a good one. Without that signal there is nothing to trigger the second attempt.
2. Run every task at a low effort setting.
3. Pass each result through the tests, checker or validator.
4. Re-run only the failed tasks at a higher effort setting.
5. Add up the full cost: the cheap attempts (including those that failed), the escalated attempts and the checker itself.
6. Record the time penalty too. A task that fails the first pass takes double the wall-clock time.

In Anthropic's coding runs, this two-pass scheme held the pass rate of running everything at the higher setting, or slightly beat it, for a little over half the cost. That figure already counts the failed cheap attempts. Treat it as a direction to verify on your own eval, since it is not a guarantee.

Adopt the pattern for the saving and do not promise a quality lift from it. If response time matters as much as spend, report the seconds added on failed tasks beside the dollars saved.